# Reading or archiving a single tunnel certificate in Python

When a call in the Anthropic Python SDK targets one certificate of a tunnel, the certificate's ID goes first and the tunnel's ID is written as the keyword `tunnel_id=`, even though the tunnel comes first in the URL. Archiving uses POST /v1/tunnels/{tunnel_id}/certificates/{certificate_id}/archive, and reading uses GET /v1/tunnels/{tunnel_id}/certificates/{certificate_id}. The result in each case is a `BetaTunnelCertificate`. These beta methods are `archive` and `retrieve` on `client.beta.tunnels.certificates`, each declared as `(certificate_id, *, tunnel_id)`.

```python
certificates = client.beta.tunnels.certificates   # client is the SDK client
certificates.archive(certificate_id, tunnel_id=tunnel_id)    # BetaTunnelCertificate
certificates.retrieve(certificate_id, tunnel_id=tunnel_id)   # BetaTunnelCertificate
```